# Worked example: one build through a plugin release pipeline

A Claude Enterprise organization publishes an internal plugin from CI with the Plugins API. The plugin is already pinned through the API, which means new uploads are stored but members keep the chosen version until the pipeline promotes another. Content scanning, the claude.ai setting that checks newly stored versions, is on.

The job first reads the plugin and records `latest_version_id`. It then uploads the tagged build:

```http
POST /v1/organizations/plugins/{plugin_id}/versions
```

Next it reads the new version with `GET /v1/organizations/plugins/{plugin_id}/versions/{version}`. The first read shows `content_scan.status` as `processing`, so the job waits 30 seconds between further reads. The scan completes inside the usual 1–2 minutes. Had it stalled, the job's own 15-minute limit would have ended the loop, because the API sets none.

The gate, in plain Python over the parsed response:

```python
def can_promote(version):
    scan = version["content_scan"]
    if scan is None:
        return True  # no scan to check
    return scan["status"] == "completed" and scan["assessment"] in ("pass", "warn")
```

In this run the result is `completed` with `fail`. The job does not promote the build and saves its version ID. It still sends `POST /v1/organizations/plugins/{plugin_id}` with `served_version_id` set to the version it wants to keep serving.

Later, an organization owner allows the failed version in claude.ai, an action also open to members whose custom role can manage **Libraries**. The API can now report `completed` with `warn` and the failed scan's `reason`, in which case `can_promote` returns `True` and promotion is permitted. The function has no way to distinguish this from an ordinary warning, since the response carries no sign that the version was allowed.